# Design note: code connections for a Claude Tag channel

**Context.** A team keeps one service on GitHub and another project on GitLab, and wants to work with both from Slack through Claude Tag. A connection is what gives Claude access to an outside tool from a channel, and an admin adds any connection a channel is missing.

**GitHub.** The Code connection to GitHub is required for repository work. Through it, Claude clones a repository, reads the repositories granted to the channel, and opens draft pull requests.

**GitLab.** An admin connects GitLab with an access token. Claude then goes through the GitLab API to read projects, manage issues, and comment on merge requests. Cloning belongs to the GitHub connection.

| Host | What Claude does |
| :- | :- |
| GitHub | Clones and reads granted repositories, opens draft pull requests |
| GitLab (access token) | Reads projects, manages issues, comments on merge requests through the API |

**Verification.** To confirm the setup, post this in the channel:

```text
@Claude what can you access from this channel?
```

Besides the connections, the reply lists which repositories the channel can reach.

**Failure mode.** When Claude answers that a repository isn't configured, the repository has not been granted for that channel, and an admin can verify GitHub access. After any change to the grant, the requester should open a fresh thread and put the repository's name in its first message, for example by starting with `@Claude in acme/data-pipeline,`.